A cloud administrator serves a customer who uses Claude on Google Cloud's Agent Platform. The customer has reorganized its storage and wants one region pointed at a different bucket, with everything else untouched.

In the Claude API beta, these settings belong to the customer's user profile, the record that registers an end customer. One path handles reading and changing them:

```
GET  /v1/user_profiles/{user_profile_id}/providers/google/data_controls
POST /v1/user_profiles/{user_profile_id}/providers/google/data_controls
```

She starts with GET, named Get Google-Managed Data Controls, which returns the profile's encryption keys and storage buckets along with each region's status. She then sends POST, named Update Google-Managed Data Controls, which can turn a control on or off, or change the key or bucket set for a region. Controls and regions left out of the request stay as they are, so she includes only the region that is moving.